Kenji's data-analysis agent already summarizes long conversations, drops stale lookups and saves notes between sessions. Two problems remain. Side investigations clutter the main conversation, and database queries return huge result sets that he would rather never see in the window at all.

What he already has in place are compaction, tool-result clearing and memory, three context engineering strategies with first-party support in Anthropic's API. They are not the only levers for managing an agent's context.

Subagents fit his first problem, because they isolate work in their own context. A side investigation handed to a subagent fills that subagent's window and leaves the main one alone. Programmatic tool calling fits the second, because it keeps large results out of the context window entirely. This differs from tool-result clearing, which removes results only after they have entered the window and grown old.